`anthropic_workspaces` is a data source in the Anthropic Terraform provider, which is in public beta and installs from the source address `anthropics/anthropic`. It lists an organization's Workspaces and returns them in a read-only attribute list called `items`. None of its arguments is required. The five optional ones are `ids`, `include_archived`, `include_default`, `max_items` and `user_profile_ids`, so a block with no arguments is valid:

```hcl
data "anthropic_workspaces" "example" {}
```